A construction-supply distributor pays for the Claude API through invoices from Anthropic. Its product manager is adding Claude account login to the contractor ordering site. She plans to press publish on Monday, assuming that the approval wait leaves time to polish the logo before customers see it.

That wait doesn't exist for her organization. Sign in with Claude (beta) treats organizations with invoiced billing, meaning those that Anthropic invoices, as a special case. The OAuth app is live as soon as it's published, and later changes need no review.

She should finish testing first, by signing in as a test user and confirming that the approval page shows the app's name and that the token response holds an `id_token`. Then she can publish on the day customers should get access. A logo update afterward won't send the app back to review, as it would for most live apps.